An outdoor-gear co-op's engineer cites a 61% saving to justify downgrading the member-services agent. A colleague asks how close the accuracy call was.

It was close. The figure comes from Anthropic's first tau2-bench retail search with the Claude API skill's `hillclimb` command, which started from Claude Opus 5 at default effort (76.0% passed, $0.142 USD a task). The final setup, Claude Sonnet 5 at `low` effort with one prompt edit, cost $0.055 USD and scored 74.3% on three fresh runs, 1 task in 57 below the start. A 2-point tolerance band had been set beforehand, and the result stayed inside it by 0.14 of a task. It fell short of the rounded-up floor, 43 of 57 (75.4%), that the search used for its verdicts. The engineer should decide his own tolerance first and report the confirm runs beside the saving.